A veterinary software company is launching a second product line with its own budget, staff, and API keys. Leadership still wants employees to sign in the same way everywhere, and the platform developer dreads maintaining a spreadsheet of accounts.

A Claude Enterprise parent organization fits this. One customer can link many claude.ai and Claude Console organizations beneath a single parent, for example separate ones for production and staging.

| Shared by all | Separate for each organization |
| --- | --- |
| Identity | Billing |
| SSO (single sign-on) | Members |
| SCIM | Projects and API keys |

The spreadsheet is unnecessary, since the Claude Compliance API can list the linked organizations with one key. The parent itself carries no workloads and never appears in Claude Console, which shows only the Claude Console organizations linked beneath it.